One timeout from a supplier's server, and a bike shop's price-sync agent gives up for the day. One malformed row, and it halts to wait for a review. The agent runs on Claude Fable 5.2, and the developer finds two leftovers in its context.

The first is a memory note reading "never retry", saved during an old incident. Claude Fable 5.2 keeps following old instructions like this, so they should be deleted once they stop being relevant. The second is a validation condition, "stop and review at the first error". Such a condition can block autonomous work, and the fix is to remove it, or narrow it, where the stop isn't needed.

Both edits belong in new conversations only. With the rules loosened, the developer still routes risky or irreversible actions through a confirmation step of their own.